**Q: I ran the branding assistant from the Claude Agent SDK demos and expected an ongoing chat, but it stopped after giving me a plan. Is it supposed to end there?**

Yes. The AskUserQuestion HTML previews demo in anthropics/claude-agent-sdk-demos is one-shot. You send a single prompt asking for help branding a new product, and Claude uses the SDK's `AskUserQuestion` tool to take you through decisions one at a time, such as color palette, typography and vibe. Options show up as live HTML mockups, including sample UI, color swatches and type specimens.

To answer, click the card you prefer, or type a free-text reply if none of them fit. Once its questions are done, Claude presents a final plan and the run finishes.